**Getting the previous day from a date column**

Moving a date back by one day takes four different spellings across five dialect groups. PostgreSQL and Redshift use arithmetic, `date_col - INTERVAL '1 day'`. Snowflake adds minus one with `DATEADD(DAY, -1, date_col)`. Databricks/Spark SQL writes `DATE_SUB(date_col, 1)`. BigQuery and MySQL share a single form, `DATE_SUB(date_col, INTERVAL 1 DAY)`. Claude finds these expressions in `references/sql-dialects.md`, which the data-context-extractor skill uses when generating skills; that skill is part of the data plugin in Anthropic's knowledge-work-plugins repository.